**Getting the `/context` breakdown as data in the TypeScript Agent SDK**

Claude Code answers the prompt `/context` with an assistant message containing a markdown table in `message.content`. An application on Agent SDK v0.3.232 or newer doesn't have to rely on that text, because the reply also includes the report in structured form. Only this reply has the structured copy, and older versions omit it, so keep the markdown as a fallback. The structured copy has the type `SDKContextUsage` and sits in the `context_usage` field.

```typescript
if (message.type === "assistant" && message.context_usage) {
  console.log(message.context_usage);
}
```